After a Claude API call fails with an HTTP error code, a developer usually wants to know what the code means and whether to retry. Both answers are in the Errors reference (`https://platform.claude.com/docs/en/api/errors.md`). A different question is which limits currently apply to a given tier and model. Those figures are listed in the Rate Limits reference (`https://platform.claude.com/docs/en/api/rate-limits.md`).